The backend of a language-tutoring app runs entirely as pods on Amazon EKS. Its developer wants those pods to reach the Claude API using their own identity, and would like the setup with the fewest steps.

Workload Identity Federation (WIF), in which a workload exchanges a signed identity token to authenticate to the Claude API, gives EKS workloads two options. The recommended one calls the AWS STS `GetWebIdentityToken` API. The alternative is the Kubernetes projected-token path, which has fewer configuration steps but works only inside a pod.

Because every tutoring component runs in a pod, the projected-token path is a valid choice here. If the team later moves essay grading into a Lambda function, that function cannot use projected tokens. It would need `GetWebIdentityToken`, which works on Lambda, EC2, ECS, and EKS wherever AWS credentials are present.